**Course steps you can skip when Claude runs through your Google Cloud project**

Lessons such as Claude Platform 101 or Claude Code 101, and Claude API samples, may tell you to obtain an API key, save it, check your credit, or log Claude Code in to an Anthropic account. None of those steps applies when your service has no API keys, charges through Google Cloud, and connects Claude Code by way of your project. That describes Claude Models on Google Cloud (Anthropic managed).